**The gateway is up, but `/login` can't reach it**

A running Claude apps gateway is not yet usable from Claude Code's `/login` command. Each developer's machine first has to hold the gateway URL. In the AWS deployment example, an administrator delivers it with the organization's MDM (mobile device management) tooling, pushing to every device rather than stopping once the server side is finished. What gets pushed is the complete managed settings snippet, containing `forceLoginGatewayUrl`, `forceLoginMethod` and the opt-in `parentSettingsBehavior: "merge"`.